Of the nine studios under an animation collective, only two share the storyboard-tool budget, and their producer wants to see those two side by side. Each studio has a Claude organization linked under the collective's parent organization.

Two parameters of the Usage and Cost Analytics API (beta) handle this, and only a parent organization's key can use them. `organization_ids[]` narrows the report to the child organizations whose IDs are listed. `group_by[]=organization_id` gives each child separate rows in place of the default sum. Sent together to `GET /v1/organizations/analytics/usage` or `GET /v1/organizations/analytics/cost` with a parent-level `read:analytics` key, they limit the report to the two studios and keep their figures apart.

If a studio is missing from the result, the ID deserves a second look. An ID in `organization_ids[]` that isn't one of the parent's child organizations matches nothing. Children with HIPAA readiness enabled are also omitted without notice.